Halfway through a long run, a podcast production tool needs to give its show-notes agent a late transcript. The developer adds it without choosing a location, then searches the sandbox for `interview.txt` at a path he guessed and finds nothing.

Claude Managed Agents (beta, header `managed-agents-2026-04-01`) has a default for this case. `mount_path`, the field that chooses where a file appears, is optional. When it is omitted, the file is placed at `/mnt/session/uploads/<file_id>`, so the last part of the path is a file ID. His Python SDK call, where `session` is the running session and `file` the uploaded transcript, left it out:

```python
resource = client.beta.sessions.resources.add(
    session.id,
    type="file",
    file_id=file.id,
)
```

He should look for the ID under `/mnt/session/uploads/`. When skipping `mount_path`, he should also make sure the uploaded file has a descriptive name so the agent can identify it.